Training a summer intern, a senior analyst wants to explain what belongs at the top of a one-slide company summary and what goes in its descriptive half. The layout reference in the `/one-pager` command, part of the Investment Banking plugin in Anthropic's anthropics/financial-services repository, works as a guide.

Its header reads "Company Name (TICKER)" with a logo at the right, and a source line runs along the bottom, shown in the template as "Source: Company filings, FactSet". The Company Overview quadrant, top-left, has bullets for HQ, founded and employees; CEO and CFO; market cap and industry; and key stats. Beside it, the Business & Positioning quadrant covers the core business description, key products/services, competitive positioning and growth drivers.